**Stub, redirect or exclude: the side-effect gate**

The side-effect gate covers Claude API effort sweeps whose sample requests trigger tools that mutate real state. It offers two preferred routes, both taken before any replay: stub those tools, or point the replay at a scratch environment. When neither can be arranged, the sweep is limited to requests that are safe to replay, and the report says so. A sweep is never worth a mutation in production.